**Where plugins work in Claude Desktop for Claude for Government**

Plugins, the packages that add capabilities such as skills, slash commands, sub-agents, and hooks to Claude, work in Cowork and in Code within Claude Desktop for Claude for Government. Chat has its own rule: skills that come from the organization's plugins work there too, provided the app is Claude Desktop 1.44121.4 or later. Earlier releases do not offer those plugin skills in Chat.